An engineering manager's calendar looks about two-thirds full, yet he never finds a free stretch for real work, and he keeps walking into decision meetings unprepared.

With the Microsoft 365 connector, found in Settings > Connectors in the Claude app, Claude can search his connected tools simultaneously, including his Outlook calendar and email. He can ask it to find meetings that need prep or where he is making decisions, show where he is overbooked and where he has real focus time, and list scheduling problems to fix now. Because Claude reads mail and calendar together, it can also show how his schedule and communications relate. For example, it might report a calendar that is 65% booked but 85% once prep time is counted, or a Wednesday board presentation with no prep time on Tuesday.